When a customer cancels an order, a print-on-demand shop archives the Claude Managed Agents (beta) session that was preparing text for hundreds of product mockups. The worker process then hangs, waiting for the agent's closing remarks.

Those remarks normally come from a turn that follows a workflow run, the multi-piece job an agent starts with dynamic workflows: the run ends, the server sends the agent an ending notice, and the agent responds to it. A run ended by the session being archived or terminated gets no notice and no turn. The client sees `session.status_terminated` instead, so the worker exits on that event. In the Python SDK's loop over the session's event stream:

```python
match event.type:
    case "session.status_terminated":
        break
```

After an archive, the run's `workflow_run.status_ended` doesn't arrive on the stream either; listing the session's events is the way to read it.